A plant user still gets the day's page even when the live dashboard cannot be published. If the session lacks the artifact publish tools, or one of the calls fails, the skill delivers the page in the conversation with its placement line and adds a single plain sentence stating that the dashboard was not updated, briefly naming why: missing tools, a refused publish or a failed record write. Anthropic's Claude for Manufacturing plugin calls this rule "fall back, never stall."